**Q: New to extended conversations here. Do I need byte-for-byte identical JSON when resending history with thinking blocks to the Claude API?**

No. Preserved thinking uses a prefix check to confirm that the conversation before each replayed `thinking` block is unchanged, and it tolerates a specific list of formatting differences:

- content sent as a plain string in one request and as a single text block with the same text in another
- whitespace at the beginning or end of a text block
- text blocks made only of whitespace
- the order of JSON keys
- `1` written as `1.0`, or the reverse

A serializer that sorts keys or a helper that trims text-block edges won't invalidate anything. Don't assume tolerance beyond this list: whitespace inside the text, for example, isn't on it.